"We noticed a drop in this funnel from checkout to order confirmation. There are a bunch of flags. Here's a PR." Zain Lakhani, Pendo's Chief AI Officer, offered this as a sample insight, where the PR is a pull request generated by Claude Managed Agents. Such insights arrive continuously once a user has linked a GitHub codebase and installed a snippet for click detection and session replay recording. The product that delivers them is Pendo's Novus.